Mei has connected her calendar, email, and CRM to Claude and is deciding what to ask for first. She is tempted by an analysis she has never attempted, but she would have no way to judge the answer.

A good first sales task for Claude is one she has done several times before, because she knows what a good result looks like. The end-of-quarter territory review, where she gathers the facts and completes the analysis, qualifies. She can ask Claude for a review deck, on which others such as her manager can comment slide by slide before the meeting. She can also ask for a customer one-pager: a designed page for the customer, made from the same account facts with the internal numbers left out.